Capping a Claude Managed Agents session at $2.00 means writing `"200"`, because the amount is a string counting whole US cents. Spending is measured at public list rates, and whichever request is in flight at the cap can carry the total past it. The limit has to be put in place when the session is created, using the `budget` field with `max_list_cost`:

```json
"budget":{"type":"limit","max_list_cost":{"amount":"200","currency":"USD"}}
```